**Is there infrastructure-as-code for the Claude apps gateway AWS example? Anything unusual about applying it?**

The `terraform/` directory covers this. Inside `examples/gateway/aws` of the anthropics/claude-code repository, `terraform/` provisions the full architecture for running Claude apps gateway on AWS with Amazon Bedrock as the upstream. The detail to know in advance is that it uses a two-pass apply, so provisioning takes two passes instead of a single one. The procedure is described in `terraform/README.md`, which is the file to read before you start. These Terraform files, like the rest of the directory, are a working example to adapt and not a supported production deployment.